**A mod's answer can skip settings hooks in Claude Code**

This JavaScript hook in a Claude Code mod refuses Bash commands and never calls `next`, the function that hands the event onward:

```javascript
on('tool.call', { tool: 'Bash' }, async () => {
  return { deny: 'Bash is turned off in this project.' }
})
```

Because the chain stops there, some hooks never fire for those calls: the `PreToolUse` hooks in plugins' `hooks/hooks.json` and in every settings file except managed settings. Claude Code runs those at the end of the chain, once the last mod has called `next`. A mod that passes the event on can read what they decided in the returned result.